The Claude Console doesn't show resources that live on a self-hosted Claude Managed Agents server. Your server has its own database, separate from the hosted service, and it has a console of its own. To view the resources that you created on your server, such as agents, use the console on your server.